Look at what an agent inherited from earlier sessions when it asks permission for ordinary steps. Memory, notes and instruction files can hold warnings that no longer apply, and Claude Fable 5.2 can follow them closely enough to request unnecessary approvals. Clearing the outdated ones from its context addresses the problem, though the developer's own confirmation for risky or irreversible actions stays in place. This piling up of caution showed up mainly in multi-agent setups during Anthropic's early testing.